**Q: I've always assumed a dynamically linked library falls outside Corresponding Source under GPLv3, since it's a separate file. Correct?**

Not as a general rule. Corresponding Source is GPLv3's term for the source code needed to generate, install, run and modify a work's object code. The license text, which the anthropics/skills repository reproduces in THIRD_PARTY_NOTICES.md for FFmpeg 7.0.2, says it includes the source code for shared libraries and dynamically linked subprograms that the work is specifically designed to require, such as by intimate data communication or control flow. Interface definition files associated with the work's source files are included as well.

Anything users can regenerate automatically from other parts of the Corresponding Source need not be included. For a work already in source code form, the Corresponding Source is that same work.